An internal communications lead at a logistics company wants a web address with shift announcements added to the content that Zoom Rooms screens can display. She also wants to review, edit and prune what is already there.

The Zoom Rooms Content API calls these digital signage content items. The Rooms reference in the Zoom plugin for Claude (`anthropics/knowledge-work-plugins`) lists the operations, relative to `https://api.zoom.us/v2`:

```
GET    /rooms/content/digital_signage/contents               # list items
POST   /rooms/content/digital_signage/contents               # AddadigitalsignageURL
GET    /rooms/content/digital_signage/contents/{contentId}   # get one item
PATCH  /rooms/content/digital_signage/contents/{contentId}   # update item attributes
DELETE /rooms/content/digital_signage/contents/{contentId}   # delete one item
```

Her developer uses `POST` on the list path, because that operation adds a digital signage URL. Images and videos are added elsewhere, with `POST /zrdigitalsignage/files`. `PATCH` updates an item's attributes. Scopes differ per operation and are confirmed on the Zoom API Hub.